**Q: I'm new to the corporate-legal plugin and want to load its integration tracker export into a spreadsheet. How is the CSV laid out, and what do the workplan rows contain?**

The CSV produced by the integration-management skill in Anthropic's corporate-legal plugin has one row per item. A `section` column indicates which part of the post-closing tracker each row comes from, and the remaining columns vary by section, so workplan, consents and contracts rows do not share one list of fields. Workplan rows have nine columns: `id`, `phase`, `description`, `owner`, `workstream`, `priority`, `deadline`, `status` and `blocker`. The CSV comes from Mode 5 of the skill, which is run with the `--export` flag.